A contract developer preparing a bid needs the login method and request limits for a plant's ERP interface. He has found a hobby project whose notes disagree with the vendor's. The custom-connector skill in the Claude for Manufacturing plugin puts the vendor's and publisher's own documentation first. A technical specific such as auth method, paging, endpoint names or rate limits stays "unknown" if no official source in that run states it. When a community README contradicts the vendor, Claude is told to report the contradiction and not resolve it. Two further rules shape what the developer receives. Claude is never to give a link the run did not open, and a file the run wrote is named by its path. Every effort estimate is labelled "provisional" along with what it assumes, so he can see what his bid would rest on.